Campaign planning calls for a short description of the audience rather than a complete persona, and six slots carry it: role, company type, pain point, desired outcome, channels and priorities. They fit into a fill-in template that reads "[Role] at [company type] who is struggling with [pain point] and looking for [desired outcome]. They typically discover solutions through [channels] and care most about [priorities]." This brief audience profile is what Claude is told to create by the campaign-plan skill, the campaign brief generator in Anthropic's marketing plugin.